**Six seconds and ten seconds: when srt drops a quiet tunnel**

Six seconds after a response, a TLS-terminated tunnel that has received no further request is closed by Anthropic Sandbox Runtime (srt). Responses announce `Keep-Alive: timeout=5`, so the close comes 1 s after the advertised time. At the start of a tunnel the allowance is 10 s, counted from the ClientHello (the client's opening TLS message), for a whole request head to come in. No limit applies to how long a complete request waits for its response. These idle rules hold when `tlsTerminate` is set.